Writing code with its unit and smoke tests, reviewing changes, and checking changes for security problems are the tasks that Claude handles for engineers at an investment firm. Engineers work with it at every stage of the software lifecycle. Anthropic describes this in its guide "The AI investment firm," where it is one of the back-office use cases.